**I tried to move a Claude Tag Bundle credential to new hosts, and the API said another credential has those. Did the change half-apply?**

It didn't. When the Claude Tag API (beta, available to Claude Enterprise organizations) refuses a credential update with `credential_already_exists`, the credential that you tried to update keeps its old hosts and paths.

The refusal has status `409` and this message:

```text
another credential of the bundle has the same allowed_hosts and path_prefixes
```

So the Bundle still holds both: yours with its previous `allowed_hosts` and `path_prefixes`, and the conflicting one, whose ID is in `error.details.credential_id`. Read that other credential before touching it, because it might hold someone else's secret, which you can't restore.